**The Add a connector dialog in Claude Tag**

The **Add a connector** dialog is where an admin picks a service for Claude to hold a credential for. Reach it from **Organization settings > Claude Tag** (claude.ai/admin-settings/claude-tag): under **Claude's access**, open the **Claude's connectors** tab and click **Add**. Search for the service and select it; those Claude already has a credential for show **Connected**, and **Custom connector** at the bottom covers unlisted services. Next, enter the dedicated account's credential, review **Allowed websites** on the **Advanced** tab, and click **Connect**. This requires the **Owner** role or the **Claude Tag Admin** permission.